**The step that sends an MCP server to the registry**

Logging in from GitHub Actions does not itself publish an MCP server to the MCP Registry; a separate command follows authentication. Once the `mcp-publisher` tool is verified and the job has signed in, whether by OIDC (recommended) or with a personal access token, the workflow publishes the server with the `publish` subcommand. The registry is in preview, so data resets may occur before general availability.

```bash
./mcp-publisher login github-oidc
./mcp-publisher publish
```